**Decision guide: which elicitation style should an MCP SDK or server use?**

Elicitation is an MCP server's request for more information from the client during a call such as a tool call. SEP-2322 (Multi Round-Trip Requests), a Model Context Protocol proposal created on 2026-02-03 and now Final, set the direction described here. It is a historical record, and the current specification holds the authoritative requirements.

**You maintain an SDK whose users have existing `await`-style tools.** Keeping that in-line style is allowed: SDKs MAY support it for existing tools and for backwards compatibility. It SHOULD be marked as legacy/deprecated.

**You are writing SDK features or examples.** They need to support the multi round-trip style. The tool asks for input, the call ends, and the client retries with `inputResponses`. The code cannot count on one process seeing both calls.

**Your server is a single stdio process today and may grow.** The multi round-trip style fits. SEP-2322 openly called the model less appealing than awaiting an answer. What it buys is a move from a single-process stdio server to a multi-process remote server without major rewrites, plus a single recommended way to do elicitation.

**You would like to offer one model per deployment type.** The authors considered this, with `await` semantics retained for single-process servers and another model for multi-process ones. They rejected it as extra complexity for developers and an obstacle to changing deployment type.

**You plan to carry state between the two calls.** `requestState` holds it, and it passes through the client. Validation on the server is required, because a malicious or compromised client might tamper with it to bypass authorization checks, alter server behavior, or corrupt server logic.